**Is there any platform where outcomes for Claude Managed Agents are out of beta? I figured the first-party API would be ahead.**

There isn't one. Defining outcomes, which means giving a session a target result and a rubric so that the agent iterates until the work meets it, has beta status on every supported platform. Three platforms support the feature:

- Claude API: beta
- Claude Platform on AWS: beta
- Claude Models on Google Cloud (Anthropic managed): beta

The Claude API therefore carries the same status as the AWS and Google Cloud options. The beta header for the feature is `managed-agents-2026-04-01`.